# Onboarding conversation: retrieval with Voyage AI embeddings

*A new engineer joins a team whose Claude assistant uses retrieval-augmented generation (RAG): it finds relevant passages and hands them to Claude.*

**New engineer:** Why does our search layer call Voyage AI rather than Anthropic?

**Lead:** Anthropic doesn't have its own embedding model, and Voyage AI is one provider. Its models convert text into vectors we can compare for meaning.

**New engineer:** Is that a different technology from a generative model?

**Lead:** It's similar in that a powerful neural network captures and compresses semantic context. The quality of Voyage AI's vectors is credited to its researchers tuning each part of the process, among them loss functions, optimizer selection, model architecture and data collection.

**New engineer:** We use `voyage-4`. What were the alternatives?

**Lead:** Among the recommended general-purpose models, `voyage-4-large` has the best quality and `voyage-4-lite` has the lowest latency and cost. `voyage-4` balances the two.

**New engineer:** Every call passes `input_type`. Could I drop it or send `None`?

**Lead:** Not for RAG or any other retrieval task. Questions get `input_type="query"` and the passages we search get `input_type="document"`. The label can produce better dense vectors, which can improve retrieval quality.

**New engineer:** How does a label change the vector?

**Lead:** A prompt is placed in front of the text before embedding. Send "When is Apple's conference call scheduled?" as a query, and what gets embedded is "Represent the query for retrieving supporting documents: When is Apple's conference call scheduled?" Documents start with "Represent the document for retrieval: " instead.